A junior associate is tidying a visual summary of review findings for his supervising attorney. The block listing where the information came from and what to check before trusting it takes up space, and he wonders whether a chart-and-table view can do without it.

It cannot, under the dashboard template in Anthropic's claude-for-legal repository. That block is the reviewer note, and the template makes it the third part of every dashboard, after the summary stats and before the charts. It uses the same one-block format as any other Claude for Legal output and covers four things: sources, scope, flags and before-relying.

The template gives the reason in one sentence: "Dashboards don't skip the safety metadata." The associate should leave the note in place and in its usual format, without reshaping it for the visual layout.